**A new Anthropic provider release is out, but my pipeline still runs the old one**

*I assumed `terraform init` always grabs the latest version of the Anthropic Terraform provider. Our pipeline keeps using the same release, though. Is something broken?*

Nothing is broken. When `terraform init` selects the newest provider release, it writes that choice into the lock file, `.terraform.lock.hcl`. With that file committed to your repository, every machine that uses the configuration stays on the recorded release. Committing it is the recommended practice, because your laptop and your pipeline then agree on one version.

The release stays fixed until you ask for an upgrade:

```bash
terraform init -upgrade
```

Keep `.terraform.lock.hcl` committed after the upgrade too, so that the other machines follow the release it records.